**Opting a tool loop out of server-side conversations**

To keep a Claude tool loop off message threads (beta), say so while constructing the runner, because the SDK's beta tool runner otherwise uses a thread. C# passes a named argument and Go sets a field:

```csharp
ToolRunner(parameters, tools, thread: false)
```

```go
BetaToolRunnerParams{DisableThread: true}
```

Python uses `tool_runner(..., thread=False)` and TypeScript uses `toolRunner({ ..., thread: false })`. Left on, a runner that makes its own thread applies `continue_unthreaded` by default, the setting that carries on without `thread` after `thread_unsupported_request`.